**After Claude designs our product processes, my team has to carry them out by hand, I assume?**

Not under the approach in Anthropic's Founder's Playbook. Once process design is done, the playbook advises Launch stage founders to use Claude Cowork to build and run what it calls the operational layer, the recurring work that keeps those processes going. It lists four jobs for Claude Cowork: scheduling sprint ceremonies, routing incoming bug reports to the right place, compiling weekly metrics from your connected data sources, and maintaining the feedback loop that keeps user signals flowing into product decisions. Claude designs the processes first, and Claude Cowork operates them afterward.